A preview on an opted-in Claude Managed Agents (beta) stream connection unfolds in two steps. The client first learns what kind of event is being generated and what its ID is, through the `type` and `id` fields (C#, Go: `Type`, `ID`) of `event_start`. Content then arrives incrementally, each piece labeled with `event_id` (Java: `eventId`; PHP: `eventID`; C#, Go: `EventID`), in events of type `event_delta`. The server persists neither step, and opting in takes the `event_deltas` parameter.